**We never set overrides on most groups in our workspace. Can one request show the limits it gets from the organization alongside the few we did customize?**

Yes. Add `include_inherited=true` when calling the Claude API's beta List Workspace Rate Limits endpoint:

```bash
curl "https://api.anthropic.com/v1/organizations/workspaces/$WORKSPACE_ID/rate_limits?include_inherited=true" \
    -H 'anthropic-version: 2026-10-21' \
    -H "Authorization: Bearer $ANTHROPIC_API_KEY"
```

The response then covers every group that has organization-level limits and that the workspace can see, even groups where no workspace-level override exists. For each group you get the values inherited from the organization together with the workspace's own overrides, and every value carries a `source` field telling you which kind it is. Without the parameter, only overrides come back.